While testing against a partner's video rendering server, Kenji sees a reply labelled with a kind of outcome that his client has never heard of. His first idea is a fallback branch that treats anything unknown as success.

The Model Context Protocol (MCP), specification version 2026-07-28, rules that out. Each result carries a `resultType` string, and a client MUST consider any value it does not recognize invalid.

New values are possible, because extensions MAY add further `ResultType` values. The set of supported values MUST be built from two parts: the values of the core protocol (`"complete"` and `"input_required"`) and any additional values of supported extensions that are advertised via capabilities.

Kenji builds his accepted set that way and rejects everything outside it. An absent field is a different case: servers on earlier versions omit `resultType`, and clients MUST treat that as `"complete"`.